Contract review and NDA triage with Claude are handled by a plugin that also helps navigate compliance, assess risk, prepare for meetings and write templated responses. Its connections to outside tools are Box, Egnyte, Microsoft 365, Slack and Jira. Anthropic open-sourced this plugin as legal, one of the entries in the anthropics/knowledge-work-plugins repository.